An accountant using Claude Code with the TRES Finance plugin types two requests in one morning. The first is "show me who we have been paying that we don't have a name for." The second is "look up the supplier I saved last month." Only the first matches the `tres-export-3rd-party-contacts` skill. Its description says to trigger when a user wants to export, list or identify 3rd-party addresses, counterparties or external addresses from their transactions, even if the word "contacts" never comes up. It also applies to requests to prepare a contacts import file, find unknown addresses, or build an address book from transaction history. The second request falls outside its scope: the skill is not meant for viewing existing contacts or searching the address book, only for extracting new 3rd-party addresses from transaction data.